`allowed-tools` is a frontmatter field of a Claude Code slash command, meaning it sits in the optional YAML block at the start of the command's Markdown file. Its purpose, as the plugin-dev frontmatter reference states it, is to restrict or specify which tools the command can use. The field is not required. When it is absent, the command inherits from the conversation's permissions.

```yaml
allowed-tools: Read, Grep, Edit
```